**Who can approve tool use through a Claude Code channel**

A person who can send a reply through a relaying channel holds the power to allow or deny Claude's tool calls, such as `Bash` or `Write`, in the Claude Code session. A chat bridge that accepts messages from unverified senders would hand that power to all of them. The rule for channel builders follows: check the sender's identity first, and leave the `claude/channel/permission` capability out of any channel server that doesn't. Channels, the MCP servers that feed events into Claude Code, are in research preview and need explicit enabling in Team and Enterprise organizations.